# Troubleshooting: Claude Code on Bedrock and Vertex, versions 1.0.126 to 2.0.17

Bedrock and Vertex are third-party platforms for running Claude Code's models. These entries explain symptoms that a team on those platforms could meet in September and October 2025.

**Haiku 4.5 was not in use after updating to 2.0.17.** Version 2.0.17 (October 15, 2025) added Haiku 4.5 to the model selector, but Bedrock and Vertex were not upgraded automatically at that time. The manual upgrade was done by setting `ANTHROPIC_DEFAULT_HAIKU_MODEL`.

**Sonnet appeared although Haiku 4.5 was selected.** As released in 2.0.17, Haiku 4.5 automatically used Sonnet in plan mode and Haiku for execution. This default was called SonnetPlan.

**The default Sonnet model on Bedrock changed.** Version 2.0.8 (October 4, 2025) updated it to this identifier:

```
global.anthropic.claude-sonnet-4-5-20250929-v1:0
```

**Variables kept under `env` in `.claude.json` stopped applying.** Version 2.0.8 also removed the deprecated `.claude.json` options `env`, `allowedTools`, `ignorePatterns` and `todoFeatureEnabled`. The instruction was to configure them in `settings.json` instead.

**`/context` was unavailable.** The command was enabled for Bedrock and Vertex in 1.0.126 (September 26, 2025).

**OpenTelemetry export needed a proxy or mTLS.** OpenTelemetry (OTEL) support for `HTTP_PROXY` and `HTTPS_PROXY` arrived in 2.0.17. Mutual TLS (mTLS) for HTTP-based OpenTelemetry exporters had arrived earlier, in 1.0.126.

**Release notes were no longer fetched.** Starting with 2.0.17, `CLAUDE_CODE_DISABLE_NONESSENTIAL_TRAFFIC` disabled release notes fetching as well.